Lukas works for a Berlin-based language-learning startup whose learners are spread around the world. While registering a learner in Brazil with the Claude API, he hesitates over whether to send Germany or Brazil, and whether to write `br`, `BRA` or `BR`.

The field is `country` in the `external_user_details` object of the beta Create User Profile endpoint (`POST /v1/user_profiles`). It is the country of the entity the profile represents, not of the platform, as the platform determines it. The format is an ISO 3166-1 alpha-2 code in upper case, such as `US`, so the learner gets:

```json
{ "external_user_details": { "country": "BR" } }
```

Only the form is checked: two uppercase ASCII letters, matching `^[A-Z]{2}$`. `br` and `BRA` don't fit it. The legacy `user-profiles-2026-03-24` and `user-profiles-2026-08-18` beta headers don't accept `external_user_details`.